In Claude Platform terminology, the context window is the text a model can reference as it generates a response, and the response being written is included in it. It serves as the model's "working memory." It is not the large corpus of data on which the model was trained. A larger window lets the model handle prompts that are longer and more complex.